**How to register GitHub Actions as a federation issuer with curl**

A federation issuer is an external OIDC identity provider that Anthropic trusts for workload identity federation in your organization. The Claude API's beta Create Federation Issuer endpoint registers one. These steps add GitHub Actions.

1. Get an OAuth access token with the `org:admin` scope, either from `ant auth login --scope org:admin` or from a workload identity federation rule. Admin API keys are not accepted.

2. Send the request:

```bash
curl https://api.anthropic.com/v1/organizations/federation_issuers \
    -H 'Content-Type: application/json' \
    -H 'anthropic-version: 2026-10-21' \
    -H "Authorization: Bearer $ANTHROPIC_API_KEY" \
    -d '{
          "issuer_url": "https://token.actions.githubusercontent.com",
          "name": "github-actions"
        }'
```

The variable is called `ANTHROPIC_API_KEY`, but its value here has to be the OAuth token from step 1.

3. Check the two body values. `issuer_url` is `https://token.actions.githubusercontent.com`, the `iss` claim that incoming JWTs must match exactly. `name` is `github-actions`, a slug of lowercase letters, digits and hyphens that must be unique within the organization.

4. Decide whether the defaults suit you. This body leaves out `jwks`, `check_jti` and `max_jwt_lifetime_seconds`, all of which are optional. With them omitted, signing keys come through OIDC discovery and JTI replay protection is on, so the response shows `jwks.type` as `discovery` and `check_jti` as `true`.

5. Confirm success. The call answers with HTTP 200 and an object whose `type` is `federation_issuer`. Its `id` is a tagged ID that begins with `fdis_`, such as `fdis_01SDCCSbTxrXDpWc1phhtcfK`.